**Q: I'm new to this. What does "teach-up" mean in Anthropic's social studies differentiation rules?**

It means scaffolds for below-level students should route them up to grade-level work rather than be "just easier." The idea comes from rule R3, teach-up via prerequisites, in the social studies reference of the `k12-lesson-differentiation` skill. R3 contrasts two examples. In the good one, below-level students use a guided annotation frame, SOAPS (Source, Occasion, Audience, Purpose, Subject), to scaffold the sourcing routine, and they apply it to the same grade-level source task. In the bad one, below-level students simply get a shorter text, simpler vocabulary or fewer sources.